**Zero configuration, any set of skills**

No configuration and compatibility with any set of skills are the two claims that one Claude marketplace listing makes about setting up its plugin. As the listing tells it, a user has no settings to fill in, and the plugin works with whichever Cowork skills that user has installed, turning them into campfire characters. The plugin described in this way is Skill Campfire.